Claude Managed Agents pricing has a token dimension and a session runtime dimension. On Claude Platform on AWS, the charges from both are converted to Claude Consumption Units at the standard rate, so a session's tokens and its runtime end up in the same unit. Claude Models on Google Cloud (Anthropic managed) uses that unit too, billing usage in Claude Consumption Units.